A sales operations lead at a software company kept hearing the same complaint from her team: when a prospect mentioned a rival vendor, nobody could quickly find what the company already knew about that rival or why past deals had been won and lost. She wanted her team to ask Claude and get an answer they could trace back to something.

Klue is a connector listed in the Claude marketplace that covers this ground. It provides access to competitive intelligence, win-loss data and deal support. The listing says that connecting Klue to Claude gives instant, cited answers based on trusted competitive intelligence and win-loss data. The citations address her wish to check where an answer came from. To set it up, she uses the "Add to Claude" button on the Klue listing.